**Our token for the model provider is changing next week. On self-hosted Claude Managed Agents, do I have to push the new one out to every app and worker too?**

No, only the server side holds it. That token is the inference credential, which the server (`cma-server`) uses to authenticate its model calls to your inference provider. The server is the component that calls the provider whenever the agent needs the model, so applications and workers have no need for this credential. They carry their own: applications send the server API key with their requests to your server, and the workers that poll for work hold an environment key, which covers one environment's work queue and sessions.